Pulling an organization's activity events with a key takes exactly one scope. The events come from `GET /v1/compliance/activities`, the Activity Feed endpoint of the Compliance API, and that endpoint is available to every key holding the scope named `read:compliance_activities`. When provisioning a key for a job that only reads activity events, this is the scope to grant.

```
read:compliance_activities
```